**`send()` after an interrupted stream**

`send()` with no messages (Go, C#: `Send()`; Ruby: `send_message()`) resends a turn whose stream ended early on a message thread, the beta feature of Claude's Messages API. The call is yours to make, because the SDK thread helper performs no retry of its own. If you move on to a new turn instead, the helper works from what it kept, which is the finished blocks plus any text that arrived, and sends the full conversation in a new create request. Requests with a strict tool or a JSON output format need a new thread without the response.